The Claude Cookbook RAG guide, published July 2, 2024, organizes its Retrieval Augmented Generation system into three levels. Level 1 is Basic RAG, Level 2 is Summary Indexing, and Level 3 is Summary Indexing and Re-Ranking. Setup comes before all of them. Between Level 1 and Level 2, the guide inserts a part called Building an Evaluation System.